**If I share a Claude dashboard, does everyone see my ledger numbers?**

*I built a close dashboard in Claude from our connected ledger. I assumed sharing it sends everyone the numbers as I see them. Right?*

Not by default. You share a dashboard, or slides, the same way you share a doc in Claude, but a shared dashboard normally loads its data through each viewer's own connections. A connector is what gives Claude access to a tool such as your ledger, so every colleague who opens the dashboard needs the ledger connected on their side too. The exception is live sharing (beta), which shows viewers results from your connection and works only if your organization allows it and you turn it on.